In-house counsel at an acquiring company is asked to start a checklist of things to verify before an offer goes out. He needs items that someone can go and check. The Corp Dev (Corporate Development) template of the tear-sheet skill in the S&P Global plugin supplies a starting point in the open questions bullet of its Integration Considerations section, which must focus on concrete, actionable diligence items.

The template gives six good examples:

- regulatory approval timeline and jurisdictions
- change-of-control provisions in key contracts
- key-person retention risk, especially founders and CTOs
- customer contract transferability
- IP ownership structure
- outstanding litigation

The bullet answers one question: what would a corporate development team need to diligence before making a bid? Items of this kind can go straight onto counsel's list as tasks.